An eval script, as `/claude-api hillclimb` uses the term, is a program launched from the command line that exercises a Claude-powered app against a fixed set of prompts and prints a score. Hill-climbing means running it, reading the failures, changing the app and running it again. Two details about the script are collected before any iteration: the exact command that launches it, and the location where it writes its per-case results.